**The `skills`, `commands` and `agents` manifest keys in Claude Code plugins**

`skills`, `commands` and `agents` are optional keys in a Claude Code plugin's manifest, `.claude-plugin/plugin.json`, that change where components are found. They do not work alike. Directories listed in `skills` are added to the default scan, so `skills/` is still read. Setting `commands` makes Claude Code read that key instead of scanning `commands/`, and setting `agents` replaces the scan of `agents/` in the same way.